While testing the "pay with your own account" flow of a board-game rules explainer, a developer edits permissions, tries again at once, and gets `invalid_scope` from `auth.claude.com`.

The flow is Linked billing, a Claude API beta, and the refused call is the pushed authorization request that names the scopes. Two causes are worth checking. The request may ask for a scope the OAuth app doesn't have, such as `offline_access` while **Offline access** is off on the **Permissions** tab in the Claude Console. Turning the setting on addresses that. Alternatively, the app's scopes changed in the last few minutes and the change hasn't reached `auth.claude.com`. Waiting and sending the request again resolves it.

Older apps have a further case: the deprecated `org:billing_attribution` scope also gets `invalid_scope` when sent with `billing:attribution` or `offline_access`.